**Q: How many suggestions does claude-automation-recommender give? And what if I only care about hooks?**

By default, the claude-automation-recommender skill (part of Anthropic's claude-code-setup plugin for Claude Code) tells Claude to recommend 1-2 automations of each type. The stated reason is to avoid overwhelming the user, so Claude surfaces only the top 1-2 most valuable options per category, where the categories are hooks, subagents, skills, plugins and MCP servers.

The count changes when the user asks for one specific type. In that case the skill tells Claude to focus only on that type and provide more options, namely 3-5 recommendations. A question such as "what hooks should I use?" would therefore call for 3-5 hook suggestions and none from the other categories.